**One endpoint that controls credentials, egress and MCP servers in Claude Desktop**

Whoever controls the endpoint that supplies Claude Desktop's per-user configuration can set the inference credentials, the egress allowlist, the MCP servers, and all remaining keys in the published schema. An attacker who takes it over has achieved the equivalent of a credential compromise. For that reason the endpoint deserves the hardening given to a service that issues secrets, with deployment rights limited and each response logged. This fully trusted, self-hosted endpoint is the Claude Desktop bootstrap server.